**Porting Anthropic SDK tracing settings from Python to TypeScript, Java, PHP or C#**

Moving OpenTelemetry configuration out of the Anthropic Python SDK means renaming the options. TypeScript, Java and PHP use camelCase, so you write `openTelemetry`, `traces.contentMode`, `traces.maxContentBytes`, `conversationId` and `tracerProvider`. C# capitalizes the names: `OpenTelemetry`, `Traces.ContentMode`, `Traces.MaxContentBytes` and `ConversationId`. Two things differ further in C#. The `propagation` option, which elsewhere stops trace context and baggage headers, does not exist there. Choosing the tracer provider, the object that creates spans and passes them to an exporter, is done with `AddSource("com.anthropic.sdk.csharp*")`.